**`stop_reason: "tool_use"` with the text editor tool**

`stop_reason: "tool_use"` appears on a Claude Messages API response when Claude calls the text editor tool (`str_replace_based_edit_tool`). The `content` array then includes a `tool_use` block with an `id`, the tool `name`, and an `input` holding the command and path. A `text` block may come first, as in this shortened response from `claude-opus-5-6`:

```json
{
  "model": "claude-opus-5-6",
  "stop_reason": "tool_use",
  "role": "assistant",
  "content": [
    {
      "type": "text",
      "text": "I'll help you fix the syntax error in your primes.py file. First, let me take a look at the file to identify the issue."
    },
    {
      "type": "tool_use",
      "id": "toolu_01AbCdEfGhIjKlMnOpQrStU",
      "name": "str_replace_based_edit_tool",
      "input": {"command": "view", "path": "primes.py"}
    }
  ]
}
```